The team behind a freight-quoting assistant is choosing a setup for a new Claude Platform workspace. They prefer a zero data retention arrangement, and they would like the workspace's safety data to land in storage belonging to their own company.

Enterprise Frontier Safeguards (EFS) matches both preferences. EFS is zero data retention (ZDR), and the safety data of a workspace that uses it, called Sealed Safety Data, is written to storage that the customer owns. For the freight team, that means their own bucket.

EFS is in beta, which the team should note when planning the rollout. It also differs from legacy zero data retention (Legacy ZDR) in a practical way: a customer-managed encryption key (CMEK) can be attached to an EFS workspace on Claude Platform, while CMEK and Legacy ZDR can't share a workspace.